Several background jobs can be underway in a Claude Managed Agents (beta) session while the user goes on chatting with the agent and asking for status updates. This works because handoffs of context and results between the working agents are handled by a program that Claude wrote, not by Claude directly. The main session thread only checks in on the running jobs and reports progress. Each such program is a dynamic workflow.